**I revoked the access token, but my older Claude billing connection is still alive. Why?**

*This customer approved `org:billing_attribution`. On our newer connections, revoking a token ends everything.*

The deprecated scope is the reason. In Claude Platform OAuth (beta), sending `token` to the revocation endpoint normally ends the whole connection. An access token from an `org:billing_attribution` connection is the exception, because only that one token is ended.

To end the connection, post to `https://auth.claude.com/v1/oauth/revoke` with your client authentication parameters and either `connection_id` (an `ocon_` ID such as `ocon_01HV9Z`) or `user_profile_id` (a `uprof_` ID, which ends all your app's connections on that profile).

Even after the connection has ended, an access token issued under the deprecated scope might remain usable until its expiry.